An opera house's program-notes assistant keeps a full libretto in its system message. The developer is writing an automated check that sends a second question shortly after the first, and he needs to know which numbers prove that the stored text was reused.

With prompt caching in the Claude Messages API, the libretto's `system` block carries `"cache_control": {"type": "ephemeral"}`. A repeat request that hits the cached system message within the cache lifetime (5 minutes by default) reports `cache_creation_input_tokens` of 0, since nothing new is written. It reports `cache_read_input_tokens` equal to the token count of the entire cached system message. The `input_tokens` field still counts only the user message, just as it did on the first request. The check can compare those three `usage` values on the second response.